**The three `/login` checks under `gatewayInternalNetworks`**

`gatewayInternalNetworks` (a Claude Code managed setting, v2.1.268 or later) makes `/login` run three checks on a Claude apps gateway whose address is inside a listed public block. Every address the hostname resolves to must be inside that one block, and records outside it, private and IPv6 included, cause refusal. The developer's machine must connect from inside the same block. The connection must be direct. When all three pass, the trust prompt adds a line naming the machine's address, the gateway's address, and the declared block containing both.